Nothing from library code goes to stdout, and no secret appears in an error, a log or debug output. A caller who passes a pair of conflicting options should get an error, since a warning is not enough. If the SDK previously ignored an option, though, starting to reject it counts as a breaking change and has to be preceded by deprecation. Contributors to Anthropic's `anthropic-sdk-rust` repository find these rules in its `CLAUDE.md` file.